**Claude Haiku 4.5, 3-megapixel photo (2000x1500). What resolution does the model really get?**

It gets 1269x952 px, which costs 1,564 visual tokens (one visual token is a 28×28-pixel patch). Claude Haiku 4.5 belongs to the standard vision tier, which covers every model except Claude 4.7 and later. That tier permits 1,568 px on the long edge and 1,568 visual tokens per image, and a photo over either limit is scaled down with its aspect ratio kept.

A high-resolution-tier model such as Claude Opus 5.6 leaves the same 2000x1500 px photo at its original size and spends 3,888 visual tokens on it, since that tier allows 2,576 px and 4,784 tokens.